`BetaManagedAgentsUserCustomToolResultEvent` shows up in a Claude Managed Agents (beta) stream when a custom tool call has a result, and the server's result can arrive ahead of the call itself. On seeing it, a C# client removes its `CustomToolUseID` from the approved calls waiting to run and adds the ID to a set of closed calls. Custom tool use events with a closed ID are skipped.

```csharp
HashSet<string> closed = [];

// inside switch (e.Value)
case BetaManagedAgentsAgentCustomToolUseEvent call when !closed.Contains(call.ID):
    // handle the call
    break;
case BetaManagedAgentsUserCustomToolResultEvent result:
    approved.Remove(result.CustomToolUseID);
    closed.Add(result.CustomToolUseID);
    break;
```